For a market research product, Elias wrote a script that passes tasks among a researcher agent, a fact checker and a writer. He would like one lead agent on Amazon Bedrock to hand out the work instead.

The `multiagent` field of Claude Managed Agents fits. On the beta Create Agent endpoint for Amazon Bedrock (`POST /anthropic/v1/agents`), it accepts the coordinator topology: the session's primary thread orchestrates work by spawning session threads, and each of them runs an agent drawn from the `agents` roster.

```json
"multiagent": {
  "type": "coordinator",
  "agents": ["<researcher agent ID>", "<checker agent ID>", "<writer agent ID>"]
}
```

Amazon Bedrock supports only `type: "coordinator"`, and a request with any other type fails with a 400 error. The three agents in Elias's roster must already exist, must not be archived and must not have `multiagent` set themselves.